# Capacity problems and refusals look different in server-side fallback

Server-side fallback lets the Claude API retry a refused request on another model and return a single response. It is a beta (header `server-side-fallback-2026-07-01`) on the Claude API and on Claude Models on Google Cloud (Anthropic managed), and the request's `fallbacks` field controls it. Capacity trouble can touch such a request at two points, and the two produce different results.

The first is an error on the request itself. When a rate limit error or an overload error comes back, no fallback was triggered, because a refusal from a safety classifier is the one event that starts a fallback. The client retries that error, and `fallbacks` gives no protection against it.

The second point comes after a refusal. The requested model was refused, and the model that could have taken over was rate limited or overloaded. What the caller receives is a refusal in which `recommended_model` names that model. Two remedies exist: send the request to the named model directly, or raise the rate limits for it.

Neither case calls for new wording. Rephrasing is the remedy for a third outcome, a refusal that comes with a `fallback_message` entry. That entry shows that a fallback model ran, so a refusal alongside it means the fallback model declined as well.

The same entry means something milder when the response is an answer. If the fallback model replied and the response holds no `fallback` block, sticky routing sent the turn straight to that model, and no model declined at all. Reading `stop_details` and `usage.iterations` is how a developer finds the cause behind a refusal that remains.